An operations lead at a logistics firm, Ingrid, has been asked to remove an analytics vendor's embedded dashboard from every employee's Claude conversations. She holds the Owner role on the company's Enterprise plan.

The dashboard belongs to an interactive connector, one that shows a service's app inside Claude. Owners on Team and Enterprise plans can block its tools for the whole organization. Ingrid first notes the tool names under **Interactive tools** in her own connectors list, then follows these steps:

1. Go to **Organization settings > Connectors** (https://claude.ai/admin-settings/connectors) and select the connector.
2. Find **Tool permission restrictions** or **Tool permissions**. If tabs appear, look under **Tools** or **Configuration**. If no tools are listed, connect the connector with your own account first.
3. Select **Blocked** for each interactive tool.

Everyone in the organization who uses the connector is covered, and individual users can't override the restriction.